A game studio's tools programmer watches the assistant in his issue tracker say "Thinking…" and then never answer. He runs the Linear × Claude Managed Agents bridge from anthropics/claude-quickstarts behind an ngrok tunnel. The bridge posts a reply after Anthropic's webhook reports that the session is idle, so he inspects ngrok's request log:

```bash
curl localhost:4040/api/requests/http
```

What he finds narrows the fault:

- No POST to `/managed-agents/webhook`: a workspace mismatch on the Anthropic side, or the endpoint was not saved.
- A POST answered with 401: a signing key mismatch.

If the bridge's own log shows `could not post to linear=…`, the message names the cause. Usually it is a missing entry in `.linear-tokens.json`, the file where the bridge keeps its Linear tokens, and reinstalling at `/oauth/authorize` fixes it.